A keyboard-driven developer hates reaching for the mouse to jump between jobs, and he also keeps wondering how full his current conversation is and how much he has used. The April 14, 2026 redesign of the Claude Code desktop app added features for both concerns.

New keyboard shortcuts cover session switching, spawning new sessions and navigation. To see the full list, he presses ⌘ + / (or Ctrl + /). For the second question there is a new usage button, which shows both the context window and session usage at a glance. One look at that button tells him where he stands on each.